Code that has to meet security standards, performance benchmarks or style guidelines is one kind of work that can benefit from a draft being checked and revised. Professional communications in which tone and precision matter are another, as is any case where first drafts keep falling short of what is required. For all of these, Anthropic's March 5, 2026 workflow patterns article suggests considering the evaluator-optimizer workflow, an iterative cycle between a generating agent and an evaluating agent.